**Which label fits which place in your product**

A partner integrating the Claude Agent SDK need not use Claude branding at all, but the placement decides the wording if they do. If your agent already has a name, you may write "{YourAgentName} Powered by Claude." Inside a menu whose label is already "Agents," the single word "Claude" is permitted. For a dropdown menu, the preferred label is "Claude Agent."